**When checked exceptions left the Java client**

Checked exceptions, which Java forces callers to catch or declare, were taken out of Anthropic's Java client on February 21, 2025. Two method changes shipped alongside that removal: `JsonField#asX()` gained support for known values, and the `AsyncStreamResponse` type received an `onCompleteFuture()` method. All of this was part of version 0.3.0 of the Anthropic Java SDK (anthropic-sdk-java).